**Design Note: The Principles Behind Anthropic's Web Crawling**

Anthropic shares the principles by which its web robots, ClaudeBot, Claude-User and Claude-SearchBot, collect data. Three of them concern how the bots behave on a site.

**Low disruption.** Crawling should not be intrusive or disruptive. Anthropic aims to keep disruption minimal by paying attention to how quickly it crawls the same domains. Where appropriate, it also respects Crawl-delay, a non-standard robots.txt extension for limiting crawling activity.

**Respect for stated preferences.** A robots.txt file holds a site's rules for crawlers. When the file contains a "do not crawl" signal written as an industry standard directive, Anthropic's bots honor it. An owner can therefore express a refusal in a format the industry already uses.

**Respect for barriers.** The bots also respect anti-circumvention technologies. CAPTCHAs are one example: Anthropic will not try to bypass them on the sites that it crawls.

Two channels keep site owners in contact with Anthropic about these bots. The first is email, for owners who have further questions or believe a bot may be malfunctioning. The sending address matters, because reports are difficult to verify unless the address includes the domain under discussion. An administrator of example.org should write from an example.org address.

The second channel is a notification form, linked from the Claude Help Center article that covers Anthropic's crawling and how to block it. Owners who complete the form can be notified when that article changes substantially.